Volunteering for a community theatre, Owen pastes his server's address into the Zoom app settings, and Zoom sends a short scrambled string as a test. He does not know what he is supposed to send back.

That test is CRC (Challenge-Response Check) validation, a POST with the event `endpoint.url_validation` that must be answered within 3 seconds. The webhook server example in the Zoom plugin (anthropics/knowledge-work-plugins) shows the reply. Its CRC handler takes `plainToken` from `req.body.payload`, hashes it with HMAC-SHA256 using the webhook secret token, encodes the hash as hex to get `encryptedToken`, and returns status 200 with JSON holding both values:

```javascript
function handleCRC(req, res) {
  const { plainToken } = req.body.payload;

  const encryptedToken = crypto
    .createHmac('sha256', WEBHOOK_SECRET_TOKEN)
    .update(plainToken)
    .digest('hex');

  res.status(200).json({ plainToken, encryptedToken });
  console.log('CRC validation successful');
}
```

`WEBHOOK_SECRET_TOKEN` comes from `process.env.ZOOM_WEBHOOK_SECRET`.